**Runbook: getting a Java service to reach the Claude API from a network with an outbound proxy**

This runbook covers a service built on the Anthropic Java SDK that works on a developer machine and is moving to a host whose outbound traffic passes through a proxy. The steps run from the smallest change to the largest.

1. **Start with JVM flags.** The SDK client picks up the JVM's proxy settings without any code, so a launch option such as `-Dhttps.proxyHost` may be the whole fix.

2. **Set the proxy on the builder if it belongs in code.** The builder's `proxy()` method takes a `java.net.Proxy` object that holds the proxy's hostname and port:

```java
import com.anthropic.client.AnthropicClient;
import com.anthropic.client.okhttp.AnthropicOkHttpClient;
import java.net.InetSocketAddress;
import java.net.Proxy;

AnthropicClient client = AnthropicOkHttpClient.builder()
    .fromEnv()
    .proxy(new Proxy(Proxy.Type.HTTP, new InetSocketAddress("proxy.example.com", 8080)))
    .build();
```

HTTPS requests travel through a `Proxy.Type.HTTP` proxy too.

3. **Add authentication for a password-protected proxy.** Call `proxyAuthenticator()` on the same builder, and keep the `proxy()` call in place.

4. **Leave SSL alone unless you have a concrete reason.** The builder offers `sslSocketFactory(...)`, `trustManager(...)` and `hostnameVerifier(...)`, but most applications should not call them. The system defaults include special optimizations that a modified implementation can lose.

5. **Replace the HTTP client last.** Try the SDK's network options first. If they fall short, change the dependency from `anthropic-java` to `anthropic-java-core`, copy the `OkHttpClient` class out of `anthropic-java-client-okhttp` into your project and customize it, then pass the customized client when constructing `AnthropicClientImpl` or `AnthropicClientAsyncImpl`.